Removing a single version of a skill and removing the skill are two distinct actions in the Claude Platform Skills API, and the path decides which one happens. A `DELETE` request whose path ends at the skill ID, `/v1/skills/{id}`, is Delete Skill. When the target is one version, the path continues with `versions` and the version to remove:

```
DELETE /v1/skills/{id}/versions/{version}
```

That longer form is the Delete Version operation.